anthropics/commerce-agents is Anthropic's reference repository for building commerce agents on Claude, presented in "A guide to the anatomy of effective commerce agents" on September 2, 2026. It holds both a consumer agent and a merchant agent, with runnable examples for retail, travel, telecom, and entertainment. The repository also includes a Claude Code plugin with an eval-authoring skill, built with the eval approach that Anthropic's guide recommends.